**Q: How do I receive Claude's response incrementally in Go, and where do errors show up when I do?**

Use streaming, where the response arrives as a series of events. In the Anthropic Go SDK, call `client.Messages.NewStreaming` with a context and `anthropic.MessageNewParams`. It returns a single stream value. Advance with `stream.Next()`, read each event with `stream.Current()`, and check `stream.Err()` once the loop ends to detect errors:

```go
stream := client.Messages.NewStreaming(context.TODO(), anthropic.MessageNewParams{
	Model:     anthropic.ModelClaudeOpus5_6,
	MaxTokens: 1024,
	Messages: []anthropic.MessageParam{
		anthropic.NewUserMessage(anthropic.NewTextBlock("What is a quaternion?")),
	},
})

for stream.Next() {
	event := stream.Current()
	fmt.Printf("%+v\n", event)
}

if stream.Err() != nil {
	panic(stream.Err())
}
```

Unlike `client.Messages.New`, the call has no second `err` return value.